**I never granted Computer access or Routines in our custom roles, yet they're switched on. Why, and where do I change it?**

Claude Enterprise plans turn them on to keep users' access unchanged. When Computer access or Routines (now called Scheduled tasks) is on for your organization, custom roles that include Chat, Claude Code, Cowork, Chat and Cowork unified, or Claude in Chrome have that capability enabled. Roles whose capability access is set to "All capabilities" or "All generally available" include both automatically.

Computer access lets members reach their computer's files, apps, and browser from scheduled tasks, Claude on the web, or Claude Mobile. Routines run Claude Code autonomously in the cloud. To restrict either, turn it off under Remote sessions on the role's Capabilities tab.